**Guided or manual: two ways to set up the Slack Managed Agents quickstart**

The Slack × Claude Managed Agents quickstart (`managed-agents/slack` in anthropics/claude-quickstarts) connects Slack to a Claude Managed Agent, an agent that Anthropic runs. Its README offers two setup paths.

The guided path hands the sequencing to Claude:

```bash
cd managed-agents/slack
bun install
claude "walk me through setting this up"
```

The manual path leaves it to the developer:

```bash
ant auth login                  # or export ANTHROPIC_API_KEY
ant apply agents environments
cp .env.example .env
bun run dev
```

| | Guided | Manual |
|---|---|---|
| Who reads `skill.md` | Claude reads it and drives the rest | The developer follows its local dev checklist after copying `.env.example` |
| Agent creation | Part of the walkthrough, along with the webhook | `ant apply agents environments` |
| Slack and webhook configuration | Part of the walkthrough | Taken from the checklist's Slack and webhook halves |
| Env vars | Part of the walkthrough | `cp .env.example .env`, then the checklist |
| Server | The walkthrough covers `bun run dev` | The developer runs `bun run dev` |

Both paths depend on `skill.md`, the project file that holds the mental model, the gotchas, the setup checklist and the debugging guidance. In the guided path Claude takes the Slack app, the agent and webhook, the env vars and `bun run dev` in the order that works. In the manual path the `ant` CLI, which must be version 2.0 or later, handles authentication through `ant auth login`, and exporting `ANTHROPIC_API_KEY` is the alternative to logging in.